Claude Code on the web changed what unlinking a GitHub account does, according to the Claude Code 2.1.334 changelog. Members' own scheduled tasks on that account's repositories are no longer turned off by the unlinking. One group is treated as before: scheduled tasks run under Claude's agent identity are still turned off.